The Delegation exercise in Claude Academy's AI Fluency Framework Foundations course includes advice on how to talk with Claude about a delegation plan, the plan for dividing a task between you and AI. It says to have an actual conversation that goes back and forth, and not to just make statements or list answers. The reason given is that you and the AI may each see something the other doesn't.